Claude 1 and the Claude Instant models were retired by Anthropic on November 6, 2024. Three other early models, Claude 2, Claude 2.1 and Claude Sonnet 3, had their deprecation announced on January 21, 2025. The first date marks a retirement, while the second marks a deprecation announcement.